**Q: My plan was to port a popular outside framework to Anthropic's SDK and submit it as a Claude Cookbooks notebook. A colleague says that kind of thing usually gets turned down. True?**

Your colleague is right. The issue guidelines for the Claude Cookbooks repository (anthropics/claude-cookbooks, file `.github/ISSUE_GUIDELINES.md`) list "Translations of external frameworks or projects into the SDK" first among the things the repository generally doesn't accept.

Three other categories appear on the same list: notebooks that primarily promote external tools or services, content that duplicates existing official documentation, and proposals without concrete implementation plans. The list is headed "We generally don't accept," so it describes the usual outcome for these four kinds of submission.